Fatima runs an adult literacy program. In the theory-of-change diagram Claude drew for her in chat, a causal chain with a clickable assumption under each arrow, the link from enrollment to regular attendance is marked strong. She has watched learners drift away after the third week and privately doubts it.

Her doubt deserves weight. The assumptions Claude surfaces are a reading of the program, not a verdict, and she should check the visual against her own understanding. Where Claude rates an arrow strong and she has been worried about it, the fix is to tell Claude what she has seen, for example: "About the enrollment-to-attendance arrow: many learners stop coming after week three." The note under that arrow can then be rewritten around her evidence.